**One delta per browser action**

Stream logs from a web agent show a single `input_json_delta` for each browser call, even when the call types a long paragraph into a form. Nothing was lost or merged: that one delta carries the call's complete `input`. Each member tool of the Claude browser use tool (`browser_toolset_20260801`) streams this way on the Messages API, a limitation known as whole-input streaming, under which arguments aren't sent piece by piece.